**Smart Report deletion event in the Claude Compliance API: does it mean the report is gone from the list too?**

Not necessarily, so check `purge_confirmed`. The activity `claude_insights_report_deleted`, returned by `GET /v1/compliance/activities`, means that an archived Smart Report (an aggregate analysis of the organization's usage) was permanently deleted and its document was removed. Whether the report was also removed from the organization's report list is a separate matter, and `purge_confirmed` reports it.

The person deleting is either an organization admin or the delegate who ran the report, meaning a member the organization allowed to run reports on a limited scope.